A founder checking which page of a pitch deck or investor update draws the most or least attention, a sales team sending presentations and RFP (request for proposal) responses, a consultant co-editing findings and turning old decks into mobile-responsive pages, and an agency or creator handing out media kits, templates, pitches and help docs from one permanent link: these are four use cases from a single Claude marketplace listing. They describe the intended audiences of the Docfarm plugin.